**Q: When Claude for Manufacturing has a dozen things for me to confirm, why doesn't it give me one big table? That would be quicker.**

Its `approval-gates.md` tells the plugin's skills to put such items to you one at a time and to record only what you actually confirmed. The file explains with an example: a fourteen-row table that asks you to "confirm or correct each line" gets a single "looks fine" in reply, and that answer confirms nothing. It adds that the rows nobody read are the ones that get joined wrong. Asking item by item means each recorded confirmation corresponds to something that was put to you individually.